A developer at a veterinary scheduling startup is writing a job that collects daily figures on how each teammate uses Claude Code. She is unsure which credential the job needs and who in the company can issue it.

The job calls the Claude Code Analytics API, which reports daily Claude Code productivity metrics for organizations that use the Claude Platform. That API is part of the Admin API, so it takes a Console Admin API key. Such a key can be recognized by its prefix, `sk-ant-admin01-...`.

Creating the key is a task for an organization admin, who does it on the Admin keys page in the Claude Console at platform.claude.com/keys/admin-keys. If the developer lacks that role, she asks an admin. Her job then sends the key in the `x-api-key` header. The Analytics API key made in claude.ai is a different key type, used for the Claude Enterprise Analytics API.